**Troubleshooting entry: the pre-upgrade backup printed an error**

*Applies to:* self-hosted Claude Managed Agents on Kubernetes or Docker Compose, during the database backup that precedes an upgrade to 0.20.0.

*What it means:* a backup that produced any error isn't usable. Hold the upgrade, fix the cause, and make the backup again under an unused file name.

*On Kubernetes,* compare what you ran with this form:

```bash
set -o pipefail
PGSSLMODE=require pg_dump -d '<connection-string>' -Fc \
 | age -r "$(cat cma-backup.agepub)" -o cma_server-<old-version>.dump.age
```

Then check the inputs:

- The connection string comes from `migrate.database.url` in the server values file. Fall back to `database.url` only when the first is unset.
- The string contains no password, because the command prompts for one. A default install keeps the password in the `cma-server-db` Secret.
- Any certificate path in the string refers to a copy on the machine where you run the backup.
- `pg_dump` has the same major version as the database server (16 or later). A mismatch can make a later restore fail.

*On Docker Compose,* `pg_dump` runs through `docker compose exec` against the `postgres` service, so no connection string is needed:

```bash
set -o pipefail
docker compose exec -T postgres sh -c 'pg_dump -U "$POSTGRES_USER" -d "$POSTGRES_DB" -Fc' \
 | age -r "$(cat cma-backup.agepub)" -o cma_server-<old-version>.dump.age
```

Confirm that you are in the old Compose directory, that the two `POSTGRES` variables were left unchanged, and that the stack's database is still running.

*On both platforms,* the command reads the public key `cma-backup.agepub` from the current directory and needs `age` 1.4.0 or later.

*After a clean run:* you can continue with the upgrade. Testing the backup is optional and confirms that it loads.